**How the SearchAtlas Toolkit plugin is put together**

The SearchAtlas Toolkit is a plugin on the Claude marketplace. Its listing describes it as the official SearchAtlas command-line toolkit, offering workflows for search engine optimization (SEO), Google Business Profile (GBP), pay-per-click advertising (PPC), content and AI visibility. These workflows are powered by the SearchAtlas MCP, where MCP stands for Model Context Protocol.

Several kinds of component make up the plugin. The first is a connector named Searchatlas, which connects to `mcp.searchatlas.com`. The second is a hook named SessionStart, which runs when a session starts.

A skill named `using-searchatlas` is also included. It holds the toolkit's foundational routing rules, its golden rules and a parameter reference. According to the skill's description, it should be used whenever the user works on tasks such as SEO, Google Business Profile, PPC / Google Ads or content generation.

Slash commands are the remaining kind of component. For someone learning them, the plugin supplies its own index in the `/help` command. This command is a reference that lists all `/searchatlas:*` commands and describes which SearchAtlas capabilities each one uses.

The skill and `/help` both serve as references, with different subjects. Rules and parameters for the toolkit are in `using-searchatlas`, while the catalogue of commands and the SearchAtlas capabilities behind them comes from `/help`.